**We keep a Python worker and a TypeScript web service, and both need Claude token counts. Are the SDK calls spelled the same, and does the result field change case too?**

The method name differs, but the field doesn't. Anthropic's Python SDK calls it `client.messages.count_tokens`, while the TypeScript SDK calls it `client.messages.countTokens`, which you await:

```typescript
const resp = await client.messages.countTokens({model, messages});
console.log(resp.input_tokens);
```

Here `model` is a model ID such as `claude-opus-5-6` and `messages` is the list of messages to count. In both languages the count is read from `.input_tokens`, with the underscore kept even in TypeScript. Each service should pass the model ID it uses for inference, because Claude token counts are model-specific.